In a real-estate research assistant, Claude starts a slow property report and then asks to pause until it finishes. The developer's loop treats the pause as needing no reply and sends the user's next question instead. The request fails.

That pause is a wait call, made with the wait tool that async tools provide on the Claude Messages API, and it needs an answer like any other call. The 400 error is `` `tool_use` ids were found without `tool_result` blocks immediately after ``. It appears when a call in one of Claude's responses has no result in the next message, or when other content sits ahead of its result.

The loop should answer every call of a response, the wait call included, in the message right after that response. The `tool_result` blocks go first, and the user's question follows them.